**Odd one: I could attach a Bundle on Claude Tag's Slack page in claude.ai, but attaching the same Bundle to a workspace got refused. Why the difference?**

Read-only mode in the Claude Tag API (beta, Claude Enterprise only) locks an ordinary Bundle's attachments in three places: channels, group direct messages, and workspaces. There, attaching and detaching are refused, and the Bundle can't be deleted while it is attached to one of them. Anywhere else, attaching and detaching are allowed, and that includes the Slack defaults, which is the **Slack** page you used.

"Ordinary" here means any Bundle other than the on-call Bundle or a channel's own Bundle. People can attach, detach, and delete those two wherever they are attached.